A health informatics analyst spends her afternoons switching between a chat with Claude and a separate window where she checks clinical codes by hand. She would rather have Claude reach the coding system itself. The SNOMED CT Terminology connector, listed on the Claude marketplace, is made for this. SNOMED CT is a clinical terminology used in electronic health records, and the connector gives Claude direct access to it through SNOMED International's terminology server. With that access, Claude can search, validate and expand SNOMED CT concepts. The listing is at claude.com/marketplace/plugins/snomed-ct-terminology, and it carries an "Add to Claude" button, which is where the analyst starts.